Before recommending an add-on to his colleagues, a platform architect at a travel company wants the complete inventory of what it would let Claude call in their monitoring system.

The Coralogix plugin in the Claude marketplace, which lets Claude explore and debug Coralogix observability data (logs, metrics and traces), lists 16 tools:

```
get_alert_event_details_v1
read_dataprime_intro_docs_v1
get_logs_v1
get_traces_v1
get_schemas_v1
list_incidents_v1
get_incident_details_v1
metrics__list_v1
metrics__metric_details_v1
metrics__range_query_v1
read_metrics_guidelines_v1
read_rum_log_intro_docs_v1
read_rum_sdk_docs_v1
get_datetime
manage_alerts
manage_parsing_rules
```

Thirteen of the names end in `_v1`; the three that do not are `get_datetime`, `manage_alerts` and `manage_parsing_rules`. The listing describes their combined purpose as running queries, inspecting incidents and alert details, and grounding answers in data the team already relies on. The architect can find the list under "Tools" at claude.com/marketplace/plugins/coralogix.